One result array per tool call is the rule when PHP code builds tool results by hand for the Claude API's beta tool runner. Inside `foreach ($runner as $message)`, the code walks `$message->content` and picks out the blocks in which Claude asks for a tool. It runs the tool on the block's `input`, copies the block's `id`, and attaches a cache marker for prompt caching, producing the array below, where `$searchDocuments` is the tool being run. The test that selects those blocks is `$block instanceof \Anthropic\Beta\Messages\BetaToolUseBlock`.

```php
$toolResults[] = [
    'type' => 'tool_result',
    'tool_use_id' => $block->id,
    'content' => $searchDocuments->run($block->input),
    'cache_control' => ['type' => 'ephemeral'],
];
```